`usage.server_tool_use.web_fetch_requests` is the field in a Claude Messages API response that reports how many web fetches the request made. It sits in the `server_tool_use` object within `usage`, alongside `input_tokens` and `output_tokens`. This example shows a response in which Claude used the web fetch tool once:

```json
{
  "usage": {
    "input_tokens": 25039,
    "output_tokens": 931,
    "server_tool_use": {
      "web_fetch_requests": 1
    }
  }
}
```